**Q: Claude Tag is too chatty in one channel and too quiet in another. What controls do I have? It also posts a scheduled summary I'd like to adjust.**

You have three ways to change how much Claude Tag replies on its own:

- Quiet a single thread.
- Turn unprompted replies off for a whole channel.
- Tell Claude which kinds of untagged messages to answer.

The first two suit the chatty channel, depending on whether the problem is one thread or the whole channel. The third suits the quiet one.

The scheduled summary is a separate matter. Work Claude Tag does on a schedule rather than in reply to a message is a routine, and routines have their own controls, separate from these three.